Claude Fable 5.2 is cheaper per token than Claude Fable 5.1, and Claude Mythos 5.2 is cheaper than Claude Mythos 5.1 by the same amounts. All prices below are USD per million tokens.

| | 5.1 models | 5.2 models |
| --- | --- | --- |
| Input | $10 | $8 |
| Output | $50 | $40 |

Choosing between Claude Fable 5.2 and Claude Mythos 5.2 doesn't affect these rates, because the two share one price list.